Forward proxy support in the Claude Enterprise MCP tunnel stack means its connections to Anthropic can travel through an HTTP forward proxy, an intermediary for outgoing traffic. The stack, which makes private Model Context Protocol (MCP) servers available as claude.ai connectors, still needs outbound connections; the forward proxy is a way of carrying them. It's distinct from `mcp-proxy`, the stack's own proxy component, whose job is to match each request's hostname to a route.